**How can I tell from the error that a GCS attach failed because of the key?**

*I'm writing error handling around the Claude Admin API request that attaches our Google Cloud Storage bucket to a workspace for Enterprise Frontier Safeguards. What does the response look like if someone changed the bucket's default key?*

Look for three things together:

- The status is 400.
- `error.details.error_code` is `storage_verification_failed`.
- `error.details.failed_checks` contains an `encryption` check.

The attach request returns this when the bucket's default key isn't the one it had when you activated it. Read `failed_checks` and not only the code, because `storage_verification_failed` is also used for other failed checks. In Enterprise Frontier Safeguards (beta), the remedy is to set the key back and send the attach request again.